The replay evaluation of Anthropic's On-Call Kit (`eval/replay.md`), which grades diagnoses produced from the kit's playbooks, carries one rule that applies every time it runs. A bad grade indicts a playbook file. The finding that comes out of a bad grade is therefore a proposed diff to that file, and a note alone does not satisfy the rule. This holds at setup, during the shadow period, and after playbook or infrastructure changes.